PPC & Paid Media Skills - Automations.app, a plugin in the Claude marketplace, is filed under two categories: Marketing and APIs. Its developer tier is Verified. According to the marketplace listing, Verified plugins come from developers whose identity Anthropic has verified, so the label refers to a check on who the developer, Automations.app, is.